Users looking for a skill or connector they added before Claude merged its Skills, Connectors, and Plugins tabs can locate it on the new page. Visit claude.ai/plugins, or choose "Plugins" in the sidebar, and then open Your plugins > Show all. From that list, the quick filters narrow things to plugins containing only skills or connectors. Team accounts get this page gradually from November 30, 2026 and Enterprise accounts afterward, while Free, Pro, Max, and Ultra accounts have it now.